**The level of the null decides its meaning**

Code that handles Claude API cache diagnostics (opt-in, on platforms that provide it) must notice where a null appears. If the server compared two requests and saw no divergence ahead of the last breakpoint, the whole value is null, written `diagnostics: null`; the prompt cache may still have missed. If the server had not finished comparing, an object arrives with a null inside it, and the following turn is the one to check:

```json
{"cache_miss_reason": null}
```